At a university IT office, Samuel serves so many chat channels that listing every assistant by its full identifier is impractical. He asks what the least is that his Claude Tag gateway should still check.

The README of the Claude Tag gateway sample (anthropics/claude-tag-wif-gateway-sample) prefers pinning exact agent subjects, but says that otherwise you should at minimum require your organization. It names two ways. One is to require the organization's prefix on the token's `sub` claim, which identifies the agent. The sample does this through the opt-in `organization_principals` entry in `config.yaml`, keyed by `wimse://identity.anthropic.com/org/<YOUR_ORG_ID>/agent/`. The other is to check `iss`, the issuer, together with the `tenant` claim, which is the organization ID.

The sample does not implement the `tenant` check. Since Samuel is using the code as it stands, he chooses the `organization_principals` entry, for which the example config has a commented-out version.